For defensive cybersecurity workflows, Anthropic has a separate offering that an organization can reach only after being verified through an Anthropic verification program, for example the Cyber Verification Program. That offering is Claude Mythos 5. An organization without such verification cannot use it. In pricing and in specifications, Claude Mythos 5 is the same as Claude Fable 5, so the two are set apart by purpose and by who may access them.